Storing a prompt prefix, reading it back, sending ordinary input and receiving output are priced separately for Claude models. Storing a prefix has two prices, depending on whether it goes into the 5-minute or the 1-hour prompt cache; these are the "5m cache writes" and "1h cache writes" rates. Reading a stored prefix also refreshes it and falls under "cache hits and refreshes." The remaining two rates are "base input tokens" and "output tokens." Anthropic states all five in USD per MTok, its abbreviation for one million tokens.